**Glossary for Anthropic's DeepResearch Bench II measurements of Claude**

**DeepResearch Bench II.** A benchmark for deep research agents (Li et al., 2026) with 132 tasks spread over 22 domains.

**Binary rubric.** The grading instrument for each task, derived from experts.

**Subset.** The 50 tasks Anthropic ran on November 3, 2026. They draw on all of the benchmark's themes; half are in English and half in Chinese.

**Setting.** One model at one effort level: Claude Sonnet 5.5 at `high`, Claude Opus 5.5 at `medium`, or Claude Fable 5.1 or pre-release Claude Fable 5.2 at `low`, `medium`, or `high`. Each ran on the Messages API with adaptive thinking.

**Run.** One pass with a single attempt per task. Every setting received 3 runs.

**Judge.** The model that applies the benchmark's rubric protocol, here Claude Opus 4.6. The original benchmark uses a different judge, and an Anthropic judge may favor the house style.

**Fully graded tasks.** The 44 tasks that every setting answered and the judge graded completely. The headline scores are means over these.

**Excluded tasks.** The other six: four on biology, one surveying computer security research, and one where a safety check that Anthropic adds to its own evaluations halted a single Claude Sonnet 5.5 attempt.

**Comparability.** Anthropic's scores are not comparable with the benchmark's public leaderboard.